Priya runs a two-person studio that builds web apps, and a client wants a chat window where people can ask money questions. Before she quotes the job, she wants a working example that shows which program talks to which.

The copilot-kit-ag-ui quickstart, at `managed-agents/copilot-kit-ag-ui` in the anthropics/claude-quickstarts GitHub repository, is such an example. It is a finance assistant chat app that wires a Claude Managed Agent, whose loop and container Anthropic hosts, to CopilotKit's self-hosted runtime over the AG-UI protocol.

There are three layers. The browser runs a Vite + React app that calls an Express server through the runtime API. The server sends `user.message` events to a Managed Agents session. The session answers over SSE with live previews, and the server relays the results to the browser as AG-UI events.